Suppose someone deletes an Amazon S3 bucket that a workspace had used for customer-owned storage in the Enterprise Frontier Safeguards (EFS) beta. Recreating it with the old name is the step to avoid for as long as the matching entry still appears under **Storage destinations** in the Claude Console. The replacement should go through setup as a new bucket and carry a different bucket name.